Marta has thirty minutes with the owner of a command-line tool and no agenda. She has read the code but can't say whether its bugs are nuisances or emergencies. The vulnerability detection agent in the Claude Cookbook (published April 22, 2026, Python, Claude Agent SDK) produces that agenda. Part 5 of its bootstrap threat model, titled "Open questions", lists what code alone cannot answer.

In the sample run on the practice file `canary.c`, `claude-opus-4-7` asked who supplies `argv[1]`: a local user only, a setuid wrapper, a web upload handler, an MTA or a sandbox runner. The answer decides whether the three memory bugs are local-only footguns or remote code-execution primitives. It also asked what uid, capabilities or container the binary runs as, since the blast radius (how much a successful exploit can reach) hinges on root versus nobody versus seccomp-confined. Marta can bring her own draft's questions to the meeting.